Working from the AWS Console, an engineer at a warehouse robotics firm searches for the switch that lets the team read records of Anthropic employees viewing its Claude content. Those records are Access Transparency events, and they can be read only while the Compliance API is on. On Claude Platform on AWS, the switch lives in the Claude Console. The engineer signs in to the Claude Console from the AWS Console with the Admin role, opens the Compliance page at https://platform.claude.com/data-controls/compliance, and turns on the **Compliance API** toggle. An IAM permission gates this step: the policy attached to the engineer must allow `UpdateComplianceSettings`. After the toggle is on, the `anthropic_access` events can be read from the Activity Feed, which calls for a separate IAM action, `ListComplianceActivities`.